**Empty body after a successful delete?**

*From habit I discard response bodies on DELETE calls. Does the Claude Compliance API send back anything worth parsing?*

It does, and you should read it. Every successful delete returns a small confirmation envelope with two fields: an `id` and a `type` discriminator that names the outcome. Delete chat responds like this:

```json
{
  "id": "claude_chat_01H5CWunD7RpVJ5bHa8RCkja",
  "type": "claude_chat_deleted"
}
```

Inspect `type` before you record the delete as confirmed. For a chat the expected value is `claude_chat_deleted`. For Delete file, Delete project document, and Delete project, take the exact value from each endpoint's response schema in the API reference. A confirmed delete is permanent, with no recovery window. These endpoints serve Claude Enterprise organizations and require `delete:compliance_user_data`.